**Decision guide: which `commerce_common` module serves your runtime**

Each agent in Anthropic's anthropics/commerce-agents repository is defined once and runs on the Messages API, the Claude Agent SDK and Managed Agents. Whichever runtime you work with, it imports two layers: `commerce_common`, with one module for each mechanism the roles share, and the role packages `shopping_agent` and `merchant_agent`, which contribute types, prompts, tool contracts and gates. Use the cases below to find the module to read first.

**If you work on the Messages API runtime,** read `turn.py`. It collects the turn helpers, among them user text, eager tool dispatch, tool-result blocks, usage and the stop reasons that end a turn. History compaction and `round_closes_turn` in this file are for earlier models.

**If you work on an Agent SDK runtime,** read `agent_sdk.py`. It holds the plumbing those runtimes share and a `round_closes_turn` hook, and it requires `claude-agent-sdk`.

**If you work on an MCP server,** read `mcp_server.py`, which requires `mcp`. Its `registrar` omits tools that are switched off and omits the `status` argument. The loopback bind guard is in the same file.

**If you deploy to Managed Agents,** read `manifest.py`. It resolves a Managed Agents manifest, and the script `scripts/deploy_managed_agent.sh` runs it.

**If your change concerns one role's prompt, tool contract or gate,** leave the common package and look in `shopping_agent` or `merchant_agent`.